When a symlink listed under `allowRead` is missing inside a Linux sandbox, one explanation is a `denyRead` entry or credential mask located at, inside or covering the link's target; that deny prevails and the carve-out is not restored. Otherwise the link's name serves the target's contents while the target's own path remains hidden. Three things never trigger the conflict: the denied directory receiving the carve-out, whatever lies above it, and entries denying nothing, such as one naming a path that is not there. These rules come from Anthropic Sandbox Runtime (srt).